**Grouping Cowork sessions by a user-set label**

*I'd like to bucket local sessions by cost code. I thought tags existed only on chats?*

Local sessions have them too. In eligible Claude Enterprise organizations, a user can set tags, such as a cost code, on a local Claude Code or Cowork session, as long as it isn't in a claude.ai project. The Compliance API returns them in a `tags` object with the same format that chats use:

```json
"tags": {
  "cost_code": "CC-4410"
}
```

All three local session endpoints include it: list, retrieve, and messages. For grouping, the list endpoint is enough, with no transcript download. The values come from the session's latest retained Claude API call, and an organization that isn't eligible gets `{}`.